Oksana administers Ramp for a software startup. The startup's outside accounting firm asks to view its spending through Claude, and she wants to know who grants that access, where, and whether it can be ended.

With the NumbersGame Ramp plugin, which lets accounting firms read a client's Ramp business in Claude, the decision is hers. Each client's Ramp admin approves access, and does so on Ramp's own consent screen. What she approves is read-only access: the plugin never creates, approves, pays or changes anything in Ramp. The accounting firm can disconnect it at any time. A firm with many clients needs this approval from each client's Ramp admin, even though one Numbers Game login covers every client business the firm connects.